Patentability is a conclusion for a registered practitioner, reached only after a prior-art search and claim construction. A first-pass screen is therefore limited in what it may report, and "passes the initial screen, warrants further investigation" is as near as it can come. For that reason Anthropic's invention-intake skill, found in the ip-legal plugin of the claude-for-legal repository, forbids Claude from calling an invention "patentable."